`anthropic.claude-opus-5-5` identifies Claude Opus 5.5 in Claude in Amazon Bedrock, the Messages API served on the `bedrock-mantle` endpoint. Its leading `anthropic.` is a provider prefix that model IDs on this endpoint carry, as in `anthropic.claude-sonnet-5` for Claude Sonnet 5 and `anthropic.claude-haiku-4-5` for Claude Haiku 4.5. The full prefixed string is the value of `model` in the request body:

```json
{
  "model": "anthropic.claude-opus-5-5",
  "max_tokens": 1024,
  "messages": [
    {"role": "user", "content": "Hello, Claude"}
  ]
}
```